Before adapting anything for his outdoor-gear shop, Jonas wants to see one request turn into several differently styled product descriptions. The Claude Cookbook's orchestrator-workers recipe includes a complete example: an orchestrator LLM picks the approaches, and worker LLMs write them.

He needs Python 3.9 or higher, `pip install anthropic`, the `ANTHROPIC_API_KEY` environment variable and the recipe's `util.py` helpers. With the `FlexibleOrchestrator` class and the two prompt templates defined, the run takes two statements:

```python
orchestrator = FlexibleOrchestrator(
    orchestrator_prompt=ORCHESTRATOR_PROMPT,
    worker_prompt=WORKER_PROMPT,
)
results = orchestrator.process(
    task="Write a product description for a new eco-friendly water bottle",
    context={
        "target_audience": "environmentally conscious millennials",
        "key_features": ["plastic-free", "insulated", "lifetime warranty"],
    },
)
```

`ORCHESTRATOR_PROMPT` is the planning template and `WORKER_PROMPT` is the writing template. No `model` argument is given, so the default `claude-sonnet-5-5` applies. The call prints the analysis, the identified approaches and each draft, and stores the analysis and drafts in `results`.